`thinking-binding-controls-2026-08-01` is the Claude API beta header that enables `thinking.block_binding.prefix_mismatch_behavior`. Setting that field to `"drop_block"` lets a conversation continue after a thinking block fails the prefix check. Send both the header and the field on the retry and on each later request in the conversation. On Claude Sonnet 5.5 and Claude Haiku 5.5, `block_binding` works only with adaptive thinking:

```json
"thinking": {
  "type": "adaptive",
  "block_binding": {"prefix_mismatch_behavior": "drop_block"}
}
```